Context editing grew in two steps on the Claude API in the autumn of 2025. The feature, which provides strategies to manage conversation context automatically, launched in beta on September 29, 2025. That initial release supported clearing older tool results and tool calls when a conversation approached token limits. On October 28, 2025, Anthropic expanded it with thinking block clearing, identified as `clear_thinking_20251015`, which enabled automatic management of thinking blocks.